**The eval directory is hidden from the agent**

The eval directory, `evals/` unless you configured another, holds a Claude Code plugin's test cases. A `claude plugin eval` run (v2.1.269 or later) can't read this directory. The agent under test therefore has no view of the case definition's prompt, of its graders (the pass/fail checks applied to the result), or of sibling cases in the suite.